Each sample query in the test set for a text-to-SQL analytics assistant runs three times against Claude. The developer's restart logic checks only whether a query's ID appears in the output. A query interrupted after its first run is therefore skipped entirely, and his workaround of rerunning such queries leaves duplicates.

Resume in a Claude app's eval runner should be idempotent at the (case, rep) key, where a case is one input and a rep is one repetition of it. On restart, the runner reads `results.jsonl`, collects the pairs already written, and runs only the missing ones. A query with rep 0 on disk gets its other two reps and nothing else. Keying on the pair skips exactly what is finished, and it never produces a duplicate-rep row whose score came from one model call and whose transcript came from another.